**Calls that include the account's email address**

A call that holds or reads the account's email address can be turned down by Claude Code, and the same goes for a call that names a script holding or reading it. Telling Claude to try again with the address left out is the fix. The check should not be treated as a security boundary, because it isn't one. Its message is `This call was refused: it, or a script it names, holds or reads the account's email address`.